As an auction progresses, a bidding assistant adds `role: "system"` messages with updated rules. Its router sometimes selects Claude Opus 4.7, which returns a 400 error, so the developer considers deleting those messages from the database.

Deleting them is the wrong fix. Only select Claude models accept `role: "system"` messages, and Claude Opus 4.7 is one that rejects them. The stored history should keep them, and each request should be assembled in the code that picks the model, which here is the router.

For a model that doesn't accept system messages, the router omits them from that request. Any instructions or tool changes the model needs go into that request's top-level system prompt and tools. When the conversation returns to a model that accepts them, the router sends the full stored history with the original system prompt and tools; otherwise the request can get a 400 error.